In the last week of August, a school office manager was dreading the job of typing hundreds of student names into class lists. ClassDojo's photo-based roster import, powered by Claude, removes the manual entry. A teacher can snap a photo of a class roster, or even an entire school directory, and the Claude-powered AI makes sense of different data structures and processes the content instantly. For whole directories, it matches and updates existing records. Anthropic's ClassDojo case study reports that roster setup that used to take 20-30 minutes now takes seconds, and that ClassDojo has seen teachers create a half-dozen full classes in under two minutes. The case study presents the feature as an example of what Sidekick, ClassDojo's AI teaching assistant, can do.